**Q: What hardware was m5-onboard built on, and what does it target now?**

The m5-onboard skill, which ships in the cwc-makers plugin and provisions M5Stack ESP32 boards with UIFlow 2.0 firmware, was developed against an M5Stack Basic v2.6. That board has a CH9102 USB bridge, an ESP32-D0WDQ6-V3 chip and 16 MB of flash. From there the skill was generalized to cover the rest of the M5Stack Core family. Its current default target is a different board, the Cardputer-Adv, which uses an ESP32-S3 with native USB. The skill's main script, `onboard.py`, reflects this by defaulting to `--variant cardputer-adv`.